A solo product builder is preparing a clickable mock-up and a pitch deck for a prospective buyer. He wants the buyer to see his work with no sign of the AI product behind it, and he wonders how one publishing option compares with tools he has already tried.

The listing for the Send plugin in the Claude marketplace makes those comparisons itself. It calls Send "an Artifacts & Gamma alternative with zero Claude branding." For building prototypes and widgets, it describes Send as a "Lovable/Bolt/v0 alternative". These are the listing's own claims about where the plugin stands.

The same listing names sales pitch decks, websites and supporting code for web applications among the things to build. The builder would create the deck and the prototype as HTML in Claude and have Send publish each one as a sharable link.